**When the network team allows no inspection exceptions**

An energy utility wants Claude Enterprise to reach its outage-map MCP server over an MCP tunnel. The network team decrypts all outbound TLS and refuses to carve out exceptions. The MCP server has no login of its own, since it was only ever reachable internally.

The matching option is to let the forward proxy inspect all tunnel connections. It is appropriate only if the utility trusts that proxy with both tunnel tokens, the setup token and the connect token. Without that trust, this option shouldn't be used.

Two pieces of work follow. First, the forward proxy needs WebSocket settings. Second, once the tunnel client's image trusts the forward proxy's certificate authority (CA), the proxy can send its own requests to the MCP servers. For that reason, the developer requires OAuth on each MCP server, the outage-map server included.